**Matter-workspace skill: no conflicts check, no retention enforcement**

The matter-workspace skill in the ip-legal plugin of Anthropic's claude-for-legal repository manages per-client matter folders, but it does not run a conflicts check. Conflicts are the practitioner's or firm's job, and the intake interview for a new matter only captures what the user declares. The skill also does not enforce retention. Closing a matter archives it and does not delete it, and retention policy is out of scope.